**Type hints on MCP tool parameters**

Python type hints, such as the `str` annotation below, provide automatic parameter validation in version 1 of the Model Context Protocol (MCP) Python SDK. The hint is written in the parameter list of a function decorated with `@mcp.tool`, next to the pydantic `Field` that describes the parameter for Claude:

```python
doc_id: str = Field(description="Id of the document to read")
```

In this line, `str` drives the validation and the description explains what `doc_id` is for.